An engineer at a bike-share operator is writing an internal dashboard. After a colleague edits the label on an agent's memory container, the row should refresh, and he wonders what the edit call gives back to fill it in.

The Claude API's beta Update a Memory Store endpoint, `POST /v1/memory_stores/{memory_store_id}`, returns a `BetaManagedAgentsMemoryStore` object, which represents the memory store, a named container for agent memories scoped to a workspace. The example 200 response has eight fields:

```json
{
  "id": "id",
  "archived_at": "2019-12-27T18:11:19.117Z",
  "created_at": "2019-12-27T18:11:19.117Z",
  "description": "description",
  "metadata": {
    "foo": "string"
  },
  "name": "name",
  "type": "memory_store",
  "updated_at": "2019-12-27T18:11:19.117Z"
}
```

He can match the row by `id` and display `name`, `description`, `metadata` and `updated_at`. The `type` field carries the value `"memory_store"`.